A freelance web developer has been asked by a client, a bakery, to set up Pinterest publishing from Claude. Before installing anything, she wants to know which outside service the plugin talks to, so that she can note the address in her handover document.

The marketplace listing for MakeBox for Pinterest answers this in its "What's included" list. The plugin contains a connector named Makebox Pinterest, and that connector connects to pin.makebox.ai. The connector's name is written "Makebox Pinterest", with a lowercase b, while the plugin itself is written "MakeBox for Pinterest". For the handover, the developer records three things: the plugin is MakeBox for Pinterest, its connector is Makebox Pinterest, and the address is pin.makebox.ai. The plugin as a whole creates, publishes and schedules Pinterest Pins from Claude.